Owen teaches secondary-school history and asked Claude to gather articles from an archive that requires a member login. Claude reached the sign-in page, and Owen wanted to do that one step himself.

Claude's cloud browser handles this. It runs on Anthropic's servers and is in beta, rolling out gradually on Pro, Max, and Ultra plans on web, desktop, and mobile. The sequence is:

1. Open the cloud browser from its card in the chat or task.
2. Select "Take control."
3. Complete the step, in Owen's case signing in.
4. Select "Hand back to Claude," which reads "Hand back" on iPhone and Android.

During step 3 Claude can't use the browser, but it can see what Owen enters. After he hands back, Claude stays signed in to the archive in that chat and can act as him unless he signed out first.